Processes, process labels, process links and landscape nodes are the Clarity objects that show up in the tool names of one Claude marketplace plugin. The matching tools are `createClarityProcess`, `createClarityProcessLabel`, `createClarityProcessLink` and `createClarityLandscapeNode`, and label assignment has its own tool, `assignClarityProcessLabels`. The plugin that supplies them, by connecting a user's Duvo workspace to Claude, is Duvo.